Two teammates at a logistics startup are returning loaner computers and need Claude Code off both. Farid installed it on Windows through WinGet. Yuki, who works in JavaScript all day, installed it as a global npm package. Claude Code is removed according to its installation method, so each of them needs a different command.

Farid removes the WinGet package by its identifier:

```powershell
winget uninstall Anthropic.ClaudeCode
```

Yuki removes the global npm package, keeping the `-g` flag and the full scoped name:

```bash
npm uninstall -g @anthropic-ai/claude-code
```

Each then types `claude` to check the result. If the command still runs on either machine, the likely explanation is another installation of Claude Code or a leftover shell alias from an older installer, which has to be found and removed as well.